Two customers want the same market research assistant: one buys its cloud services through Google Cloud, the other through Amazon. The assistant's main selling point is a view of what each research agent did, and the vendor has to confirm that this view can be offered to both.

The view relies on session threads in Claude Managed Agents. In a multiagent session, every agent works in its own thread, which has its own event stream. Session threads are available in beta on four platforms:

- Claude API
- Amazon Bedrock
- Claude Platform on AWS
- Claude Models on Google Cloud (Anthropic managed)

The Google customer is covered by the last entry, and the Amazon customer has two options. The status is beta on all four platforms, threads are always on in Managed Agents, and the required beta header is `managed-agents-2026-04-01`.